To speed up a rollout, Aiko had her script fire off twelve requests in parallel, one per department, all for the same company Plugin in her university's Claude Enterprise organization. Several came back with `503`, and those departments' settings had not been applied.

The Plugins API expects installation-setting writes for one Plugin to arrive one at a time. When several calls to Set Plugin Installation Setting (`POST /v1/organizations/plugins/{plugin_id}/installation_settings/{target}`) for the same Plugin land simultaneously, the server works through them in sequence and may answer some with `503` rather than apply them.

The fix is to replace the parallel fan-out with a plain loop: send the write for the first RBAC Group, wait for its response, then send the next. For the writes that were refused, Aiko can pause a second or two and resend, because the write is safe to repeat.